Claude Managed Agents works only partly with Enterprise Frontier Safeguards (EFS), the beta Zero Data Retention (ZDR) offering for eligible organizations. Sessions can run in some workspaces that use EFS, though not in all of them. Where a session does run, it isn't eligible for ZDR. Anthropic stores the data of each session, which includes its prompts and responses, and EFS does not cover that stored data.